**Whose prices apply to the rescued answer?**

*My cost estimator multiplies everything by Claude Fable 5.2 rates, since `claude-fable-5-2` is the model I request. We use the Claude API's beta `fallbacks` parameter with `claude-opus-4-8`, plus prompt caching. Is the estimate right?*

Not for rescued requests. With server-side refusal fallbacks, the API re-runs a declined request on the fallback model in the same call, and that rescue bills at the fallback model's own rates, here those of `claude-opus-4-8`. Cache repricing is applied automatically.

The declined attempt counts too: a decline that happens mid-stream is billed at normal rates. A decline before any output is a separate case, covered in [How refusals are billed](https://platform.claude.com/docs/en/build-with-claude/refusals-and-fallback#how-refusals-are-billed).